Claude Science is an agentic research app from Anthropic for the digital workflows core to scientific progress. It spans planning research, running analysis and explaining the results, and the scientist does all of this through natural language with Claude. Anthropic describes Claude Science as an "AI daily driver" that takes the toil out of science, so that researchers spend their time on the work only they can do.